**By the time my Inference hooks server hears about a tool call or a file, has it already happened?**

Not yet. Each Inference hooks frame (Claude Enterprise only) is sent ahead of the action it covers:

- **Prompt frame:** once per governed inference request, before inference starts.
- **Tool call frame:** when a model response contains tool calls, before any of them runs, and only in organizations with **Validate tool calls** on.
- **File frame:** for a file that a file check covers, before the file is stored, and only in organizations with **Check files** on.

In all three cases Anthropic waits until your AI security server responds or the verdict timeout elapses. If tool call or file frames never show up, check whether the matching setting is on.